**Q: A colleague told me /macro-brief in the FXMacroData plugin is just a connection test with a summary attached. Is that what it does?**

No. In the FXMacroData plugin for Claude, `/macro-brief` is a research command: it builds a sourced macro brief, meaning a macroeconomic briefing with its sources, from available releases and indicator history. Those are its two stated inputs, and the Claude marketplace listing describes it as "Build a sourced macro brief from available releases and indicator history". The connection test is a separate slash command, `/connection-check`, which checks the hosted FXMacroData connection and the no-key USD catalogue.